Server-executed tools on the Claude API are `web_search`, `web_fetch`, `code_execution` and `tool_search`. Anthropic runs the code for each of them. The developer enables the tool in the request, and the server handles everything else. A `tool_result` block, which applications use to return the output of tools they run themselves, is never constructed by the developer for these four tools.